Priya builds an online tutoring site, and she wants a chime to play whenever a student enters the lesson. She wired up a listener, but nothing ever happens. The Zoom Meeting SDK Web troubleshooting guide in the partner-built Zoom plugin (anthropics/knowledge-work-plugins) lists three causes for `inMeetingServiceListener` events that never trigger.

First, the listener may have been registered too late. It can be registered before or after init, but the SDK must be ready. Second, the event name may be wrong, since names are case-sensitive. Third, the meeting may not be fully joined yet, so events should be expected only after the join succeeds.

```javascript
ZoomMtg.inMeetingServiceListener('onUserJoin', callback);

ZoomMtg.join({
  success: () => {
    // Now events will fire
  }
});
```

Priya checks each cause in turn: registration timing, the spelling of `'onUserJoin'`, and whether the `success` callback of `ZoomMtg.join()` had run.